**Q: I asked for the Claude Console sign-in email in my desktop browser, tapped the button on my phone, and got a code instead of being logged in. I thought the link was supposed to log me in directly. Is it broken?**

Nothing is broken. The automatic redirect to your Console account happens when you click the link on the same device that requested the login email. On a different device, the email still shows the "Sign in to Claude Console" button, but clicking it generates a verification code. Take the code from your phone and enter it on the original device where you requested the email, which here is your desktop browser. Entering it there authenticates you into the Claude Console.